EvenUp, which builds Claude-based tools for personal injury law firms, tracks the cost of every task, so a spike can be traced to its source within a day. Emre Yamangil, the company's Principal Machine Learning Engineer, framed the challenge this way: "Getting one case right is easy. Getting the hundred-thousandth case right at a cost a firm can actually afford is the hard part." He added, "Cost is something you engineer."